**How do people properly test whether Claude is sorting tickets into the right categories? I've only been eyeballing the outputs, and a worked reference would help.**

Anthropic's classification recipe in the Claude cookbook is the reference to open: https://platform.claude.com/cookbook/capabilities-classification-guide. It provides detailed guidance on evaluation, along with more example code for classification tasks like routing support tickets with Claude. The recipe also outlines in detail a technique for highly variable tickets, in which a vector database runs similarity searches over a dataset of examples and retrieves the most relevant ones for a given query. Pair what you learn there with clear thresholds of your own, for example 95 percent accuracy out of 100 tests, so that you can tell what counts as a good result.